**Q: I think slowly when I dictate. Doesn't Claude Code's voice dictation cut out after 15 seconds of quiet?**

That was the old limit. Claude Code 2.1.332 (November 25, 2026) changed tap-mode voice dictation to keep the microphone on until 60 seconds pass without new words or 10 minutes are up, raised from 15 seconds and 2 minutes. When it stops at a limit, the text is kept unsent, and your next tap adds to it. Voice dictation in the VS Code extension got matching limits in that release: it stops by itself after 60 seconds without recognized speech or after 10 minutes.